**Scheduled 3 a.m. review that can read and write a memory store. One file?**

The schedule and the attachment fit in one deployment file, which points by path at your agent, environment and memory store files. With `ant apply` (`ant` CLI 1.30.0 or later), write `deployments/nightly.md`:

```markdown
---
name: Nightly review
agent: ../agents/reviewer.md
environment_id: ../environments/cloud.yaml
resources:
  - path: ../memory_stores/review-notes.yaml
    access: read_write
schedule:
  type: cron
  expression: "0 3 * * *"
  timezone: America/Los_Angeles
---

Review any open pull requests. Start with the oldest.
```

The `schedule` block sets a cron expression and its time zone. The `resources` entry attaches the memory store with `read_write` access. The frontmatter is the Claude API request body for the deployment, and the prose beneath it becomes the message that starts each session.